**Q: We image new laptops and want Claude Desktop to refuse personal accounts from the very first launch. Is the Enterprise organization setting enough?**

It isn't. "Limit Claude Desktop to allowed organizations (shadow IT)", an Enterprise plan control in Organization settings > Organization and access (beta, Claude Desktop 4.29.0 or later), only takes effect after a member signs in to your organization on that computer and the app next opens. To block personal accounts and other organizations before anyone signs in, set the `forceLoginOrgUUID` policy key through your MDM (mobile device management) tool. With that key, login fails if the authenticated account doesn't belong to a listed organization.

If you also use the organization setting and allow more than one organization, set the same list of allowed organizations in each organization.